**Bringing an archived Claude project back**

*Archived a project last month, need it active again. How?*

Claude gives you two ways to unarchive a project. The first starts from the archived projects tab on the Projects page: locate the project, click the three dots ("..." button) in the upper right corner, and select "Unarchive" from the menu. The second starts from the project itself: navigate to the archived project, click the three dots ("..." button) in the upper right corner, and confirm that you want to unarchive it. Either way, the project becomes active with its members, permission levels and project knowledge restored exactly as they were.